**`git` wrappers on the self-hosted runner**

A `git` wrapper on a Claude Code self-hosted runner must allow the commands that start a session. Claude Code 2.1.341 (December 9, 2026) changed those commands and brought in new ones, such as:

- `symbolic-ref`
- `for-each-ref`
- `version`
- fetches into `refs/worktree/`

These four were given as examples, so the list may not be complete.